Oluwaseun suspects that his company's LLM gateway strips something from Claude Code traffic. He opens the most recent log entry from an auto mode test session, finds no `safeguards` field even on the incoming side, and nearly concludes that Claude Code never sent one.

The last entry can mislead, because a session can stop sending `safeguards` after a failure. To find which header value or field the gateway removes or changes for auto mode's server-side checks, he uses the gateway's logs from the session he tested and locates the first request that reached the gateway with a `safeguards` field. He then compares that request, and its response, on both sides of the gateway. Any value the checks need that is missing or different, such as `safeguards` in the request or `safeguard_results` in the response, has to be passed through.